**Briefing: research content in the `/pre-meeting` prep document**

Anthropic's Claude for Financial Advisors plugin can bring a research platform's material into the prep document for a client review. The pre-meeting template numbers that platform as source 9 and gives rules for both outcomes.

**When the platform was read.** Its entries appear under Talking Points & Anticipated Questions, in a block titled "Research platform — [provider] — For discussion". Each topic searched gets one entry, reproduced exactly as returned, and the entries follow search order. The block leads that part of the document, ranking below only the underperformance point. The Sources lines from the research read are placed in the Data Note, beneath "Sources and as-of".

**When the platform was not read.** The whole block is omitted, and research goes unmentioned throughout the document, with no statement that it is missing. Any topic the advisor named is handled as a talking point drawn from the household's own sources.

**Neighbouring content.** The same part also holds plain-English talking points, likely client questions with suggested honest framing and, if available, firm insights such as firm-wide trending topics, sentiment and referral opportunities, separate from the household's own "what changed". Personal talking points remain in Relationship Signals.

**Follow-up.** The closing Action Items table lists number, action, owner and due date as a draft to confirm in the meeting. It carries no item to find, source or add research when source 9 was not read.

**Sharing.** The footer marks the document for internal use and says to run client-facing excerpts through `/compliance` before sharing.